The `env` entry in Claude Code's project and local settings was restricted on Windows in version 2.1.285 (September 29, 2026). It no longer sets `ALLUSERSPROFILE`, `SystemDrive`, or the `CommonProgramFiles` variables. Anyone who needs Claude Code on Windows to set those variables should put them in user settings or managed settings instead.